**Rubric still under debate? Leave the runner idle**

An engineer and a product owner are still arguing over one criterion in the grading rubric for their Claude application's eval. Firing off a few test cases to see what happens looks harmless, since the token spend is small. The greater loss is the owner's trust, because they believed design was still open. No paid request should go out, pilot or otherwise, until the question is resolved and the owner has clearly approved the run. Starting early is the failure mode called "running before the user says go."